Ten minutes after kicking off a bulk run of wedding-speech drafts, the sole developer of an event-planning app spots a placeholder where the couples' names should be. The job was submitted to Claude from Go and could run for a while, so she wants it stopped.

The Message Batches API supports cancellation, and the Claude Go SDK exposes it as `Cancel` on `client.Messages.Batches`. She calls it with the ID of the batch she created, checks the error, and looks at the status:

```go
canceled, err := client.Messages.Batches.Cancel(ctx, batch.ID, anthropic.MessageBatchCancelParams{})
if err != nil {
    log.Fatal(err)
}
fmt.Println(canceled.ProcessingStatus) // "canceling"
```

The value returned carries a `ProcessingStatus`, and printing it right after the call shows `"canceling"`. Checking `err` first tells her whether the cancel call itself failed before she reads that field.